**Broken words and stranded headers in RAG chunks**

A chunk that ends in "Software Engineeri" followed by one that starts with "ng" shows a word cut in the middle. In a RAG (Retrieval Augmented Generation) pipeline on the Claude API, this symptom can come with two others: pieces that lack important context from the text around them, and section headers that end up apart from the content they introduce. All three are known drawbacks of size-based chunking, the approach that divides a document into equal-length strings.